Staff at a public library keep getting approval prompts from their cataloging agent for a tool that nobody wants it to use. They reject every one. The developer had set that tool to require approval as a way of blocking it, and now looks for a "never" option.

Claude Managed Agents (beta) has no such permission policy. The three types are `auto`, `always_ask` and `always_allow`, and each one controls when an enabled tool runs. None of them takes the tool away. Under `always_ask`, the tool remains part of the agent, and each call to it waits for approval, which explains the prompts.

To remove the tool from the agent entirely, disable it. Permission policies are for tools that the cataloging agent should keep but run under some level of control.